Before anything can be pasted into Claude's memory import flow, the old AI service has to hand over what it knows, ideally all in one chat. That means one copyable code block holding every stored memory and learned piece of context, with nothing summarized, grouped, or dropped, the user's wording kept verbatim where possible, and entries shaped as `[date saved, if available] - memory content`. A closing confirmation of completeness is requested too. These requirements make up the export prompt Anthropic recommends for step one of a Claude memory import.